Core Maintainer approval is the common requirement across three types of decision. It is needed to expand scope, it follows WG consensus for additive spec changes, and it follows WG consensus together with wider review when a spec change is breaking or fundamental. This ladder of authority is set out in the charter of the MCP Server Card Working Group, a Model Context Protocol community group.